# Four mistakes in Anthropic Terraform configurations, with corrections

Each entry applies to the Anthropic Terraform provider on the Claude API.

## Pasting a token into the provider block
It may look like a quick way to get a run working, but the contents of the provider block also end up in plan files. Keep API keys and tokens out of the block.

## Declaring a second GitHub issuer
A new configuration often includes this block:

```hcl
resource "anthropic_federation_issuer" "github" {
  name       = "github-actions"
  issuer_url = "https://token.actions.githubusercontent.com"
}
```

It is right for an organization with no GitHub Actions issuer, and OIDC discovery supplies the signing keys. Where an issuer already exists, import it and set `name` to the name it already has. Should that issuer back an `org:admin` rule, make subsequent changes in the Claude Console.

## Granting half of organization access
A Workload Identity Federation profile manages organization resources only when two conditions hold. Its federation rule grants the `org:admin` scope, and you create that rule in the Claude Console. The service account it targets has `organization_role` set to `admin`, since the default of `developer` falls short. The federation permissions and constraints still limit what such a profile can do.

## Renaming a service account without a lifecycle setting
A new `name` on `anthropic_service_account` causes a replacement. The API declines to archive the previous account as long as a federation rule points at it. Add this inside the resource:

```hcl
lifecycle {
  create_before_destroy = true
}
```